**Exercise: complete a tool input accumulator (Anthropic Python SDK)**

*Problem.* A streaming request to `claude-opus-5-6` defines one tool with fine-grained tool streaming enabled, so its input arrives without server-side validation. A colleague reads the input at `content_block_start` and sees only `{}`. Explain why, then write a loop that recovers the input without an SDK helper.

*Explanation.* The first event of a streamed `tool_use` block contains `input: {}` as a stand-in. The real arguments come later as `input_json_delta` events, each with a `partial_json` string fragment.

*Solution.* Start an empty string when a tool block opens, append every fragment, and parse when the block stops. A dictionary keyed by `event.index` holds one string per block.

```python
import json
import anthropic

client = anthropic.Anthropic()
tool_inputs: dict[int, str] = {}

with client.messages.stream(
    model="claude-opus-5-6",
    max_tokens=1024,
    tools=[
        {
            "name": "lookup_book",
            "description": "Look up a book by title",
            "eager_input_streaming": True,
            "input_schema": {
                "type": "object",
                "properties": {"title": {"type": "string"}},
                "required": ["title"],
            },
        }
    ],
    messages=[{"role": "user", "content": "Find Middlemarch."}],
) as stream:
    for event in stream:
        match event.type:
            case "content_block_start" if event.content_block.type == "tool_use":
                tool_inputs[event.index] = ""
            case "content_block_delta" if event.delta.type == "input_json_delta":
                tool_inputs[event.index] += event.delta.partial_json
            case "content_block_stop" if event.index in tool_inputs:
                raw_input = tool_inputs[event.index]
                try:
                    parsed = json.loads(raw_input)
                except json.JSONDecodeError:
                    print(f"Could not parse: {raw_input}")
                else:
                    print(f"Arguments: {parsed}")
```

*Marking guide.* A full answer has all three guards. The start case accepts only `tool_use` blocks, the delta case accepts only `input_json_delta`, and the stop case accepts only indexes already in `tool_inputs`. It also catches `json.JSONDecodeError`, because the accumulated string is not guaranteed to be valid JSON. An answer that calls `json.loads` on each fragment misses the contract, which parses once, on `content_block_stop`.